**What Terraform can read about one External Storage entry**

A configuration that needs a storage entry's human-friendly label reads `display_name`, which is null when no name was set. To learn which user profile the storage is bound to, it reads `user_profile_id`, which can also be null. Alongside those are `id`, `created_at`, `updated_at`, `setup_template_version`, and the nested `provider_config` and `status`. All eight are read-only, and together they form each item returned by `anthropic_beta_external_storages`, a data source in the Anthropic Terraform provider.